Clicking **Install** in VS Code or Cursor is followed by signing in. The extension includes its own copy of Claude Code for the chat panel, so sign-in is what remains before a first conversation. With the Claude Code extension installed, open Claude Code in the editor and sign in to your account.